Signing in with his company identity stalls partway for Olu, an administrator preparing a Claude Code self-hosted environment. That feature, in public beta on Team and Enterprise plans, runs cloud sessions on runners inside the company network. He has already allowed `claude.ai`, `claude.com` and `platform.claude.com`, the hosts that interactive `claude auth login` signs in through.

His organization uses single sign-on (SSO), which needs more. To complete `claude auth login` with SSO, he must also allow egress to `api.workos.com` and `sso.claude.com` from the machine where his browser runs.

A third domain is conditional. Olu opens his identity provider's SSO settings for Claude and checks the redirect URI or Assertion Consumer Service (ACS) URL. If it is on `auth.workos.com`, he allows that domain too.